Code you write that calls Claude Models on Google Cloud (Anthropic managed) through the API or an SDK never has to pass a step where someone allows the Claude Console. People who sign in through Workforce Identity Federation skip that step as well. The step in question is Google's consent screen, which concerns only opening the Claude Console.